Pinned versions are the recommended production setting for Agent Skills on the Claude API. Pinning means giving each Skill entry in the Messages request's `container` a specific `version`, so later updates to the Skill never alter what you deployed. Without a pin, whether `version` is left out or set to `"latest"`, every request takes the Skill's newest version. In that case an upload by anyone in the workspace changes what production agents run immediately.